Out of habit from years of running web servers, a developer at a boutique hotel group ends her renewal script by bouncing every container. Those containers let Claude reach the group's room-availability MCP server, and she would like to stop interrupting them.

She can drop that last step. Her deployment is an MCP tunnel on Claude Platform (research preview) running under Docker Compose. Its proxy, the container that routes incoming requests to her MCP server, polls the file named in `tls.cert_file` and reloads it automatically:

```yaml
tls:
  cert_file: /data/tls.crt
  key_file: /data/tls.key
```

Once a renewed server certificate lands in that file, no restart is required. This holds in both flows: with programmatic access, where the setup component's `renew-cert` command does the renewal, and in the manual flow, where `openssl` signs a replacement for `data/tls.crt`.